Someone who gives Claude a task can, by Anthropic's account, start it while on the go or set it to run on a schedule. The person can steer the work from anywhere and can edit anything before it is sent out. For the tools a user already works in, connectors are available. These claims about handing off, steering and editing come from the Claude product overview page at claude.com/product/overview.